A junior engineer has to have each step spelled out and the work checked constantly, whereas a senior one can be briefed on just the goal and the why. Yoav Orlev, who runs product at Base44, used this contrast in July 2026 to describe a model he placed on the senior side, the first his team had tested that reasoned as though it understood how software is built. That model was Claude Fable 5.